**My task produces something another model can inspect. Does that change whether a multi-model Claude setup is worth testing?**

It does. A task with a visible, checkable artifact is one of the documented exceptions that justify a task-shape preflight, the check you run before trying a team of models in a Claude cost-reduction search. The reasoning is that verification transfers between models while capability does not. A second model can usefully check an output it can see, but it cannot hand its skill to the model doing the work. The exception earns you a preflight only, and the design still has to beat your best single-model and effort combination.